Paying 36% more per ticket and getting no extra correct answers was the measured result of one model upgrade made without touching the prompts. The newer model was Claude Opus 5, the older one was Claude Opus 4.8, and the system prompts had been written for the older model. The comparison averaged six prompts over 44 deterministically graded support tickets. Anthropic built the ticket set itself and reported the result on August 8, 2026, as its support-desk prompt-audit evaluation.